A language-tutoring app's C# backend compiled cleanly until its developer added one line to try a Claude API beta feature. Now the build fails with CS0104, the compiler's ambiguous-name error, on `MessageCreateParams`. The file begins like this:

```csharp
using Anthropic.Models.Messages;
using Anthropic.Models.Beta.Messages;
```

Both namespaces of the Anthropic C# SDK (13.1.0) define `MessageCreateParams`, and the beta one has no `Beta` prefix to set it apart. Importing both makes such unprefixed names ambiguous. For a file that calls `client.Beta.Messages.*`, the safest fix is to import only the Beta namespace:

```csharp
using Anthropic.Models.Beta.Messages;
```

`MessageCreateParams` then means the beta type, which matches `client.Beta.Messages.Create`. The non-beta types belong to calls through `client.Messages.*`.